The invoice-matching bot at a plumbing supplier runs all day on a service account key, yet a report filtered to that key as the caller comes back empty.

In Claude Platform's Usage and Cost Analytics API (beta, header `anthropic-beta: analytics-usage-cost-2026-08-24`), the developer had used `actor_ids[]=apikey_...`. That filter matches only requests attributed to the key itself. A service account key acts as its linked service account, and a personal key acts as its linked user, so those identities are the `actor` and the key is not.

The filter that returns every request a key authenticated, whoever gets the attribution, is `api_key_ids[]`:

```text
GET /v1/organizations/analytics/usage?starting_at=2026-09-01T00:00:00Z&ending_at=2026-09-08T00:00:00Z&api_key_ids[]=apikey_01Rj2N8SVvo6BePZj99NhmiT
```

Legacy workspace keys are the exception. They have no linked identity, so such a key is its own `actor`. The `api_key_id` dimension applies only to Claude Console organizations.